For an online town hall, an events technician called Mei wants each spoken line shown on a projector with the speaker's name in front of it. She already has an `RTMSClient` from `@zoom/rtms` stored in `client` and needs to attach it to the meeting and read the words.

The RTMS example in the Zoom plugin's AI Companion Integration guide (anthropics/knowledge-work-plugins) does this in two steps. `joinMeeting` takes the meeting UUID, a stream ID and the server URL, and the `transcript` event delivers each piece of speech:

```javascript
await client.joinMeeting({
  meetingUuid: meetingUUID,
  streamId: streamId,
  serverUrl: "wss://rtms.zoom.us"
});

client.on('transcript', (data) => {
  console.log(`[${data.speakerName}]: ${data.text}`);
});
```

The speaker arrives in `data.speakerName` and the words in `data.text`. Live captions like Mei's are one use the example suggests; the others are AI sentiment analysis and compliance logging. RTMS needs Zoom's approval.